**`server_tool_use.web_search_requests`**

`server_tool_use.web_search_requests` is the nested field that gives the number of web search requests made, within a usage row from the Claude API endpoint `GET /v1/organizations/analytics/usage_report`. Its parent, `server_tool_use`, holds server-side tool usage metrics. A row covering ten searches contains:

```json
"server_tool_use": {
  "web_search_requests": 10
}
```

The endpoint is a legacy report for organizations on a Claude Enterprise plan and needs an API key with the `read:analytics` scope. New integrations should call `GET /v1/organizations/analytics/usage` rather than this report.